**How to read prompts and replies from Cowork's OpenTelemetry export**

Cowork monitoring sends events to your OpenTelemetry collector on Team and Enterprise plans. Two event types cover the conversation: `user_prompt` and `assistant_response`.

1. **Check the app version.** Monitoring of sessions on a user's computer needs Claude desktop app version 1.1.4173 or later. The `assistant_response` event needs version 1.17377 or later.

2. **Check content capture.** Content capture settings decide which content events carry beyond metadata, including prompt text. By default, response text is captured when content capture includes `assistantResponses`. It is also captured whenever user prompts are captured, so capturing prompts brings responses with it by default.

3. **Pull the prompts.** Cowork logs `user_prompt` each time a user submits a prompt. On top of the standard attributes that events share, such as `session.id`, it has `event.timestamp` in ISO 8601 format, `event.sequence`, `prompt_length` and `prompt`, the prompt content.

4. **Pull the replies.** Cowork logs `assistant_response` when the model finishes a response that includes text output. Its own attributes are `event.timestamp`, `event.sequence`, `model`, `request_id` (the API request identifier), `response_length` and `response`. A `tool_use_id` is present too when Claude sent the text by calling a message tool.

5. **Order the events.** Sort by `event.timestamp`, then use `event.sequence` for events that share a timestamp.

6. **Interpret `response` correctly.** It contains text output only and excludes thinking content. Cowork truncates it to 60 KB. If you see the literal string `<REDACTED>`, model response capture is disabled.